**Q: I administer Google Workspace for my company and our staff want Claude's Google connectors. Is there anything on my side, and where is it written up?**

There are setup steps specifically for a Google Workspace admin. You'll find them in the Claude support article "Use Google Workspace connectors": https://support.claude.com/en/articles/10166901-use-google-workspace-connectors. The same article covers editing Google Docs, Sheets, and Slides live with these connectors, which link Claude to Google's services. Note that Claude has its own organization-level step as well. On Claude Team and Enterprise plans, the Google Calendar connector doesn't show up in a member's connector list until an Owner or Primary Owner enables it for the organization.